Office Hours with Boris Cherny is an interview series hosted by Boris Cherny, Creator of Claude Code at Anthropic. In it he talks with technical leaders to uncover what is changing for their teams. The topics run from how those teams are building with Claude Code to organization design and the shifting workflows that come with it. One installment is a Q&A with Niklas Gustavsson, Chief Architect and VP of Engineering at Spotify.